**Q: What exactly do I get back from `createSdkMcpServer()` in the TypeScript Agent SDK, and can I add anything to it?**

You get the configuration for an in-process MCP server, described by the type `McpSdkServerConfigWithInstance`:

```typescript
type McpSdkServerConfigWithInstance = {
  type: "sdk";
  name: string;
  timeout?: number;
  tools?: McpServerToolPolicy[];
  instance: McpServer;
};
```

`type`, `name` and `instance` (an `McpServer`) are required, while `timeout` is optional. The part you add yourself is `tools`, an optional list of `McpServerToolPolicy` entries. Each entry names one of the server's tools and sets the permission policy for calls to it. That list requires Agent SDK v0.3.301 or later and Claude Code v2.1.301 or later, and an older Claude Code executable ignores it.